Claude in Claude.ai reconciles status updates from different connected tools into a single view when it builds a project tracker, and it may adjust a figure when those updates conflict. In an example project named Project Hermes, a team member called Sarah said "80% done" in Slack but mentioned complexity in her 1-on-1 notes. Claude entered 45% in the tracker and reported the adjustment, with its reason, among its key insights for the user.